A large language migration has to be able to resume, and in the Claude Code Migration Kit completion is recognized by one signal: the output files exist on disk. File names and paths therefore carry the resumability of the entire run, which is why the kit refuses to treat them as matters of style. These rules are written under "Naming and output paths," section 4 of the kit's rulebook template, `templates/RULEBOOK.md`, in the GitHub repository anthropics/code-migration-kit-with-claude-code.